**Q: As long as the traffic is encrypted, a self-signed certificate should be fine for my Zoom App, shouldn't it?**

No, a self-signed certificate will fail. The Zoom Apps security guide in the partner-built Zoom plugin (`anthropics/knowledge-work-plugins`) calls for a valid SSL certificate. Its TLS requirements also say that HTTPS is required for all endpoints, with TLS 1.2 as the minimum version, and that HTTP requests redirect to HTTPS. For work on your own machine you don't need to sign a certificate yourself, because the guide notes that ngrok provides HTTPS automatically for local development.